**My service account has Claude Viewer, yet its first message to Claude Models on Google Cloud (Anthropic managed) hit a permission error. Why?**

Claude Viewer (`roles/claude.viewer`) is read-only. For a permission error on a first API call, check that the caller holds `roles/claude.user` or `roles/claude.admin` on the project being called. This command grants the user role to a service account:

```bash
gcloud projects add-iam-policy-binding my-project-id \
  --member="serviceAccount:my-app@my-project-id.iam.gserviceaccount.com" \
  --role="roles/claude.user"
```

Also confirm that `claude.googleapis.com`, the service that serves the API, is enabled on that same project. If you retry immediately and the error persists, wait briefly: a new grant or a newly enabled service can take a moment to apply.